A railway operator labels Claude spending by maintenance site, using a tag key named `depot`. Its developer is building a monthly cost screen that has to include labeled chats and Claude Code and Cowork sessions as well as claude.ai projects, and he is unsure which parts of the grouping string are his to rename.

In a Usage and Cost Analytics API cost report, the `group_by` value `tags.claude_apps[<your tag key>]` brings chat and session tags in alongside project tags. Only the key inside the brackets is the organization's own. The `claude_apps` part is fixed and stays exactly as written. In the Python SDK, the argument for the railway is:

```python
group_by=["tags.claude_apps[depot]"]
```

An organization whose key is `cost_code` writes `tags.claude_apps[cost_code]` instead. Reports with chat and session tags are in beta for eligible Claude Enterprise organizations.